**Q: My code in anthropic-sdk-typescript has to deal with API fields. Should I write out my own type and list every field I know about?**

Preferably not. Most of the repository is generated from the OpenAPI spec, and its `CLAUDE.md` contributor guide prefers those generated types to hand-written copies. It also prefers code that passes through whatever it doesn't handle, so that the code needs no complete list of generated fields, variants or names.

If you do keep a hand-written list, it may need a tripwire test, which compares the list with the generated type it came from and fails when they diverge. The guide asks for one only where a missed member would cause a bug, such as a new field being dropped quietly.